The cold-start-interview skill of Anthropic's regulatory-legal plugin (claude-for-legal repository) can end its watchlist step with an offer to write a standalone watchlist memo. The offer applies if the user did not upload a watchlist or a prior gap analysis. The memo holds the content just captured: the regulators, why each is watched, and the feeds behind them. Its format is meant for circulating or handing to a new hire.